Users who want Claude to create and manage their sprites, the persistent Linux computers used for running arbitrary code, can add a plugin from the Claude marketplace for that job. Its MCP server covers all of the user's sprites with full access, and the listing's own wording is that creation and management happen "in a safe way". The plugin is named Sprites, and its marketplace page carries an "Add to Claude" link.